An engineering manager, Aiko, keeps a hand-edited spreadsheet of when her organization turned various Claude Code features on or off. It has drifted from reality, and she wants the history pulled automatically for three features: routines, Workflows and fast mode.

The Compliance API can feed that sheet. Her script calls `GET /v1/compliance/activities`, finds `ClaudeOrganizationSettingsUpdated` activities, and reads the `type` of each object in the `updates` array. A change to the Claude Code routines setting carries `"claude_code_routines_enabled"`. A change to the Claude Code Workflows setting carries `"claude_code_workflows_enabled"`, and a change to the Claude Code fast mode setting carries `"claude_code_fast_mode_enabled"`. All three share one shape: an optional `previous_value` and an optional `current_value`, each a boolean or null. One column pair in the spreadsheet therefore fits all three, provided empty cells are allowed for nulls.